Most clients of a data-labeling company use its finished app, which runs Claude on Amazon Bedrock. Two newcomers are different: a robotics lab buys API access from the company to write its own code, and a design agency uses Claude internally while also serving it to the agency's own customers.

Both want Enterprise Frontier Safeguards (EFS), which keeps retained prompts and responses in customer-controlled storage. Each needs an adjustment to its user profile, the record that identifies an end customer to Anthropic.

- **The lab:** an end customer who buys API access from the platform has the profile's access type set to `passthrough`.
- **The agency:** an end customer who serves Claude to their own customers gets two user profiles, because only their internal use gets EFS. The traffic for the agency's customers doesn't.